**Keeping agent files on AWS**

Aborting multipart uploads is one of five permissions that a self-hosted Claude Managed Agents server on Kubernetes requires on an AWS bucket. The other four let its workload identity get, put, delete, and list objects. Account placement matters too: the bucket and the server's identity belong in the same AWS account. With both in place, the preview Files API uses the bucket once `store` in the server values file names its bucket and region under the Amazon S3 backend:

```yaml
store: {backend: s3, s3: {bucket: <bucket>, region: <region>}}
```